**What IP do I add for sessions that my scheduled deployment starts in the cloud?**

I also want to hand the agent a Claude API key through a vault, trusting the allowlist to box it in.

**Answer:** There is nothing to add. IP allowlisting (beta, and for Claude Managed Agents available only on the first-party Claude API) covers your requests, not the agents. A session in a cloud environment has no address to list, even when a scheduled deployment starts it. You still need to limit the environment's network, with `networking.type` set to `limited` and only the hosts that the agent needs.

Drop the key plan. The allowlist should not be relied on to contain an agent that holds a Claude API key or Claude API access token. Keep both away from the agent, even in a vault.